The `kind` field of `SDKContextUsageCategory`, one row of the `/context` breakdown in the TypeScript Agent SDK, has four values. `used` is content that occupies the context window. `free` is the remaining window. `buffer` is the compaction reserve. `deferred` is tool schemas that Claude Code holds out of the window and excludes from the usage calculation; they are listed for awareness.

```typescript
kind: "used" | "free" | "buffer" | "deferred";
```